In a kitchen-renovation planner, long chats begin with layout reasoning and end with shopping lists. The developer added a rule that hands each chat to a cheaper Claude model once the layout is agreed, and now the later replies sometimes ignore earlier tradeoffs while the savings look thin.

A mid-conversation model switch on the Claude API has two costs. It starts the prompt cache cold, so the conversation loses its cached prefix. And where the new model cannot read the old model's thinking blocks, which hold the earlier reasoning, the conversation runs on without that reasoning.

Switch models between conversations, not inside one. The same costs apply to any multi-model design that routes a single conversation between models. If a sweep shows that only some turns need more effort, the per-message effort form, where accepted, varies effort between user turns and keeps the cached prefix.